**Default model in Claude Enterprise**

The default model is the model that every new conversation starts on in Claude Enterprise, on each surface (place where members use Claude) that supports it. The organization controls this setting. Out of the box it follows Anthropic's default, which changes over time as models are released and retired. An organization can choose its own model instead, with one exception to keep in mind: in a product where the chosen model isn't available, that product falls back to Anthropic's recommendation.